**Q: I've finished iterating on my Claude app's prompt against an eval. Which number do I lead with in the PR?**

Lead with the test score. In an eval hill-climb (run a fixed eval on a Claude-powered app, read failures, change something, run again), the cases are divided into a train split, which you read while iterating, and a test split, which you only score. The headline has three parts: the test score at baseline, the test score at the winning round, and the delta between them. Give both scores a confidence interval.

Your train improvement can appear in the report as supporting detail. It is not the claim, because it was measured on the very cases whose failures shaped your changes.